**Installing Anthropic's Product Management plugin**

Anthropic's Product Management plugin is installed in two steps. The first command adds the `anthropics/knowledge-work-plugins` GitHub repository as a plugin marketplace, and the second installs the plugin named `product-management` from that marketplace, identified as `product-management@knowledge-work-plugins`. The commands are run in this order:

```
claude plugin marketplace add anthropics/knowledge-work-plugins
claude plugin install product-management@knowledge-work-plugins
```